**Browser use tool coordinates are viewport pixels**

The browser use tool (`browser_toolset_20260801`) on the Claude API expresses positions in pixels of the browser viewport. That applies to a coordinate target on `left_click` and to the `[x0, y0, x1, y1]` region passed to `zoom`. The computer use tool measures against something else, the desktop screenshot. Declaring both in one `tools` array doesn't merge these systems: the tools work independently, so each call's numbers are read in the frame of the tool that issued it.